A developer on a freight-rail dispatch tool invents a format name for wagon codes. The Java code that assembles the request runs with no complaint, and the developer concludes the schema is fine:

```java
import io.swagger.v3.oas.annotations.media.Schema;

static class Wagon {
    @Schema(format = "wagon-code")
    public String code;
}
```

That conclusion is premature. Structured outputs, which shape Claude's JSON to a schema, involve two checks. Local validation runs in the Claude Java SDK when `outputConfig(Wagon.class)` is called, without sending a request. Remote validation happens when the Claude API receives the schema. The local check rejects unsupported constraint keywords, but it doesn't validate their values. An unsupported `"format"` value might therefore pass locally and still cause a remote error, and the Java SDK doesn't transform schemas to remove it.

Send a real request to confirm that a schema is accepted. For a custom pattern like this, drop the format and explain the code in `@JsonPropertyDescription`.